An engineer building a bug-triage agent set `max_tokens=16000` in the Messages API and assumed the whole investigation would stay under that number. After many rounds of log searches and file reads, the total output is far higher.

The setting is working as designed. `max_tokens` applies to each request separately, and a loop of tool calls is made of many requests. With interleaved thinking, where Claude can reason again after each tool result, any response in that loop can carry more thinking. A per-request cap therefore puts no bound on the loop as a whole.

For the turn overall, the feature that fits is a task budget, which gives Claude a target for the turn. The engineer can treat `max_tokens` as the limit for a single request and use a task budget for the investigation that spans the turn.